"Just scratching the surface" is how Partner Jackie Vullinghs characterized the venture fund Airtree's progress when asked about untapped potential. Her evidence of what could come next was an event the firm had planned, where team members pitch workflows to be built. That event was Airtree's internal hackathon for Claude Cowork.